Yesterday a wedding-planning app finished rerouting one venue operator's requests to its regular route. Today a support engineer with no script handy wants to switch off the operator's eligibility, and a colleague wants to automate that for future cases.

Claude Platform supports both. In the Claude Console, the engineer opens the operator's user profile and turns off **EFS eligible**, which removes the eligibility mark for Enterprise Frontier Safeguards (EFS). The timing is right, since the mark comes off after the traffic has moved. For automation, the API removes the mark as well; the request is documented for zero data retention (ZDR), and the EFS request is the same. One exception matters: the mark also covers ZDR, so it stays if the operator will be served that way. Afterward, retrieving the profile and checking `programs.efs` shows the status.